The IDC Quanta MCP connector for Claude links Claude to IDC Quanta, the technology intelligence platform of IDC Research (IDC). An IDC customer describes the market, strategy or purchase they are working on, and the connector returns finished analysis built on IDC's forecasts and data. Traditionally, applying market research meant reading through long reports to arrive at an answer such as a vendor shortlist or a competitive brief.